**Q: What does the bio-research plugin mean by saying that value is "in the eye of a belief system"? It sounds philosophical for a research planning tool.**

The phrase heads the list of key principles in the Optimization Function Selection skill, part of the bio-research plugin in Anthropic's knowledge-work-plugins repository. It comes with a practical instruction: make your belief system explicit. Different types of projects, such as basic science, technology development and invention, should be evaluated by different metrics, so the skill wants scientists to state which one they are using. The second principle follows from the first: "Lead with Your Metric." A scientist should put the chosen metric up front and should not assume that other people share the same evaluation framework.